**One agent loop for four context strategies**

Comparing an unmanaged baseline with compaction (summarizing a long conversation), tool-result clearing (dropping old, re-fetchable tool output) and memory (notes kept in persistent external storage) does not take four separate loops. The Claude Cookbook's context engineering notebook of March 20, 2026 switches strategies through optional arguments on a single Python function. Omitting `context_management`, `betas` and `memory_handler` gives the baseline, and supplying them turns features on. A session stops after at most 12 turns unless `max_turns` is changed. The function is `run_research_session`.

```python
# Baseline: no context management, no betas, no memory
baseline = run_research_session(RESEARCH_TASK, label="baseline")
```